Acceleration limits on the Claude API come into play when API usage increases sharply. Since August 11, 2025, some customers might encounter 429 (`rate_limit_error`) errors after such an increase because of these limits. Before that date, similar scenarios produced a different response, the 529 (`overloaded_error`) error.